An agent that should use GitHub's MCP tools, for example to create pull requests, gets that access at agent creation in Claude Managed Agents (beta). No credential appears in the agent definition, since a vault attached to the session supplies it. The definition lists the server under `mcp_servers` and adds an `mcp_toolset` whose `mcp_server_name` is `github` beside `agent_toolset_20260401`. In Python:

```python
agent = client.beta.agents.create(
    name="GitHub Agent",
    model="claude-opus-5-6",
    mcp_servers=[{
        "type": "url",
        "name": "github",
        "url": "https://api.githubcopilot.com/mcp/",
    }],
    tools=[
        {
            "type": "agent_toolset_20260401",
            "default_config": {"enabled": True, "permission_policy": {"type": "auto"}},
            "configs": [
                {"name": "web_fetch", "enabled": False},
                {"name": "web_search", "enabled": False},
            ],
        },
        {"type": "mcp_toolset", "mcp_server_name": "github"},
    ],
)
```